**When a link in a system prompt or document cannot be fetched**

A developer places a link in a Claude Managed Agents agent's system prompt and finds that `web_fetch` will not load it. The same happens with a link found only in an attached document, printed by `bash`, `read`, or an MCP tool, or written by Claude itself. None of those locations qualifies a URL for fetching, whereas user message text, `web_search` results, and previously fetched pages do. In the failing cases, the agent receives the error result `url_not_in_prior_context`.